`block_binding`, the preserved-thinking object sent with its beta header, does not have to be removed when a harness moves a Claude API conversation to a different model. Both can remain in the request across the switch. The API accepts the object wherever the request's `thinking` type allows it. For every Claude model that runs the preserved-thinking check, the type that allows it is `adaptive`.